SPIRE key rotation replaces JWT signing keys, by default on the same schedule as the SPIRE CA (`ca_ttl`, 24 hours). For a Claude API federation issuer registered with an inline JWKS (JSON Web Key Set), each rotation calls for two updates. The new key must be added before workloads start presenting it. Superseded keys must be removed once the tokens signed with them have expired, because Anthropic keeps trusting any stale key in an inline JWKS indefinitely.